**`CLAUDE_CODE_LAUNCHER_RUNS_API_KEY_HELPER`**

Exported with the value `1` by a corporate launcher (the organization's program that starts Claude Code), this variable is the first step in letting Claude Code renew the launcher's gateway token in Claude Desktop on 3P on macOS. It needs Claude Desktop 18.35363.0 or later and an HTTPS gateway address.

```sh
export CLAUDE_CODE_LAUNCHER_RUNS_API_KEY_HELPER=1
```

It works together with `apiKeyHelper` in the device's Claude Code managed settings, which holds the full path of a command that prints a fresh token, prints nothing else, and never prompts. Only root may be able to change the command's file, the settings file, and the folders that hold them.